**First step for `scan_unavailable`**

`scan_unavailable` is a `reason` that Claude Platform's Plugins API returns in a plugin version's `content_scan` object when `status` is `errored`. It covers two situations: the content scan could not run, or the scan's result is unavailable at the moment. The value alone does not say which one applies, so check the unavailable result before doing anything else. That check starts by reading the version again after a few minutes and acting on the new result if it has changed. The `ce-plugins-2026-09-01` beta spells the value `scan-unavailable`.